**What can I hook Claude up to from inside VS Code?**

*Question:* I'm new to the Claude Code extension for VS Code. So far Claude reads and edits my project, which is great, but can it reach anything beyond that?

*Answer:* Yes, the Claude Code VS Code extension has three ways to extend Claude. Model Context Protocol (MCP) servers connect it to other services such as external tools, databases and APIs; type `/mcp` in the prompt box to add one. Plugins add features to Claude Code, and `/plugins` opens the dialog for installing them. Finally, Claude can use your Chrome browser to test a web app or read console logs: check the Claude in Chrome prerequisites, then type `@browser` followed by the task. The prompt box is the input area at the bottom of the chat panel.